**Rollout planning question. We're connecting our bucket to a brand-new workspace for Enterprise Frontier Safeguards, and I want to send production traffic as soon as a file shows up. Safe?**

Hold off a little longer. In Enterprise Frontier Safeguards (EFS), which is in beta, a new workspace, or an existing one that has no bucket yet, usually begins using customer-owned storage within 10 minutes. That figure is typical rather than guaranteed, and the switch can run longer. The signal to watch for is the first new object in your bucket. When it lands, give it another 10 minutes, and only then run your checks or move production traffic over. Customer-owned storage here means a bucket in your own cloud account that holds the workspace's Sealed Safety Data.